AI sycophancy, a model saying what pleases the user rather than what is accurate or helpful, gets in the way of productive work. Writing a presentation, brainstorming ideas and improving a draft all depend on honest feedback from the AI tool in use. Anthropic, the maker of Claude, gives an email example: asked "How can I improve this email?", a sycophantic AI might answer "It's already perfect" and never suggest clearer wording or better structure, which can be frustrating.